After the Claude API summarizes a long conversation, the client has one step to perform: put the returned summary block back into the conversation that it sends. The removal of older turns is the API's job, since it drops everything ahead of that block on the following request. In Python the serialized form takes the type `compaction` and the `content` of the returned `block`:

```python
{"type": "compaction", "content": block.content}
```

This round trip applies whenever native compaction fires, which is the `compact_20260112` context edit used with the beta `compact-2026-01-12`.